A customer support bot saves everything it receives from a stream into the conversation history and replays it on the next turn. After an interrupted reply, the history contains a half-written refund request.

The bot streams strict tool calls on the Claude API (`strict: true` makes Claude's inputs follow the tool's JSON Schema). When such a call ends unfinished, its `tool_use` block remains open, with truncated input and no `content_block_stop` event. The stream then ends in one of three ways: `stop_reason: "schema_enforcement_failed"`, an early stop such as `max_tokens`, or an `error` event.

The open block must not be sent back in the next request. The bot should track which blocks were closed and keep the open one out of the history it resends. A response that stopped with `schema_enforcement_failed` should be discarded entirely.